**Q: What's in SECRETS.local.md from code-modernization's modernize-assess? Actual secret values?**

Not by default. The file is the credential inventory that the command has Claude write when it finds credentials in the legacy code. For each credential it lists a masked preview, the `file:line` location, the type, what the credential grants, a guess at whether it is production or test, and rotation advice.

A raw-value column is added only if you pass the `--show-secrets` flag, which goes after the system name (`<system> --show-secrets`). Even then, the raw values go in `SECRETS.local.md` alone, and the shareable `ASSESSMENT.md` stays masked. Without a git repo, the command tells Claude to refuse the flag.